**What `client.messages.batches.list(limit=20)` iterates over**

`client.messages.batches.list(limit=20)` is the Python SDK call for the list endpoint of the Claude Message Batches API, which covers all Message Batches in your Workspace. The endpoint paginates its results, yet a `for` loop over the call doesn't stop at the first page: the SDK fetches additional pages as needed. Listing is also a way to obtain a batch's `id` for polling.

```python
import anthropic

client = anthropic.Anthropic()

for message_batch in client.messages.batches.list(limit=20):
    print(message_batch)
```